The `supplier-escape-to-alternate-source` skill in Anthropic's Claude for Manufacturing plugin lists the requests it is meant to handle. Its description names three phrasings: "run the supplier escape chain," "a supplier caused this, find us an alternate," and "supplier escape to alternate source." It also applies whenever someone asks, in other words, to source around a supplier who caused a defect.